`Generated file not found` is one of several 404 `not_found_error` messages that the Claude Compliance API uses for tool-generated files and artifact versions. It comes from the generated-file metadata endpoint. The generated-file content endpoint returns `Generated file content not found` or `File content not found`. Either of those endpoints can also return `File not found` or `Chat conversation not found`. Both artifact endpoints return `Artifact version not found`. Wording depends on the endpoint, the ID's form and what is missing, but the fix is identical: look up the source chat with Get chat messages.